To have a Python agent plan a task without executing it, and to keep every streamed message for later processing, four options are set: the model, `permission_mode="plan"`, a working directory in `cwd`, and `setting_sources=["project"]`. The prompt is then sent and the replies are collected in a list. This Claude Agent SDK pattern, built on `ClaudeSDKClient`, comes from the Claude Cookbook's chief of staff agent notebook (September 12, 2025).

```python
from claude_agent_sdk import ClaudeAgentOptions, ClaudeSDKClient

options = ClaudeAgentOptions(
    model="claude-opus-5-5",
    permission_mode="plan",
    cwd="chief_of_staff_agent",
    setting_sources=["project"],
)
messages = []

async with ClaudeSDKClient(options=options) as agent:
    await agent.query("Restructure our engineering team for AI focus.")
    async for msg in agent.receive_response():
        messages.append(msg)
```